# Rules that Claude Fable 5.2 inherits from Claude Fable 5.1

Several restrictions on `claude-fable-5-2` and `claude-mythos-5-2` carry over unchanged from Claude Fable 5.1. A team coming from Claude Fable 5.1 already meets them. A team coming from another model should check its Messages API code against each one.

**Thinking.** Adaptive thinking, in which the model determines when and how much to think, is always on for Claude Fable 5.2 and Claude Mythos 5.2. Two settings try to override it, and each returns a 400 error:

```text
thinking: {type: "disabled"}
thinking: {type: "enabled", budget_tokens: N}
```

Depth of thinking is set through the effort parameter instead. All five effort levels are supported, and a request that doesn't choose one runs at `high`.

**Prefill.** A prefill is text that the developer writes as the start of the assistant's message. Both 5.2 models answer it with a 400 error, so the same guidance has to go into the system prompt.

**Tool choice.** The default, `{type: "auto"}`, works, and so does `{type: "none"}`. The two values that force a tool call, `{type: "any"}` and `{type: "tool", name: "..."}`, produce a 400 error.

**Data retention.** Like Claude Fable 5.1 and Claude Mythos 5.1, both 5.2 models are designated Covered Models and require 30-day data retention. On the Claude API, a request fails when it comes from an organization or workspace without 30-day retention. Legacy zero data retention (Legacy ZDR) arrangements don't include these models unless Anthropic expressly authorizes it. An organization on Legacy ZDR should contact its Anthropic account team or configure retention for individual workspaces.